Varying effort between user turns is a Claude API cost lever that runs routine turns at lower effort and hard turns at higher effort, using per-message effort where it is accepted. It needs a mechanism to decide which turns are hard. That can be the task type, where the application already knows it, or a classifier, whose own cost and mistakes count against the saving. As with any other cost tradeoff, validate it on the project's eval, the test set that measures output quality.